**I only sent one tool, `code_execution`, yet the response mentions two tool names I never defined. Where did those come from?**

They're sub-tools that come with it. Adding the code execution tool to a Claude API request automatically gives Claude access to both:

| Sub-tool | What it does |
| --- | --- |
| `bash_code_execution` | Runs shell commands |
| `text_editor_code_execution` | Views, creates, and edits files, including writing code |

Your request holds just the one definition:

```json
{"type": "code_execution_20250825", "name": "code_execution"}
```

The pair works together for Python: Claude writes a script with `text_editor_code_execution` and runs it with a Bash command through `bash_code_execution`. Any combination of the two can appear within a single request, and the API runs them server-side in a sandboxed container.